**`session_id` and `thread_id` in Stream Session Thread Events**

`session_id` and `thread_id` are the two path parameters of Stream Session Thread Events, a beta Managed Agents endpoint in the Claude API. Both are strings. `session_id` identifies the session, and `thread_id` identifies the thread within it whose events are streamed. They fill the two placeholders in the URL, with the session first:

```
GET /v1/sessions/{session_id}/threads/{thread_id}/stream
```